To estimate running costs, a QA engineer at a language-learning app launches five copies of the same lesson-drafting task at once on Claude Managed Agents. The average looks cheaper than the lone sessions in production. Sessions running side by side can read each other's prompt cache entries, so a parallel trial gets discounted cache reads that an isolated session would not.

Anthropic observed this in Claude Haiku 5.5's October 7, 2026 run of 79 scripted tasks, where the five attempts of each task ran concurrently. The caching factor, meaning token cost at uncached input prices divided by token cost with caching, was 1.9 on the counts as recorded and 1.7 with each session priced alone. For a production estimate of solo sessions, the engineer can re-price each one by itself: each request's prior prompt as a cache read, and its new tokens as a 5-minute cache write.